`echo.ProcessedAt != null` is the condition that separates a processed tool confirmation from a queued one in a C# loop for Claude Managed Agents (beta). A queued confirmation can still be dropped, so having sent `"allow"` for a custom tool call is no reason to execute it yet. Once a processed echo arrives, the loop takes the call out of `approved`, its dictionary of allowed calls by ID, checks that the echoed result is `"allow"`, and passes the call to `Run`, your helper that executes the tool.

```csharp
case BetaManagedAgentsUserToolConfirmationEvent echo when echo.ProcessedAt != null:
    if (approved.Remove(echo.ToolUseID, out var confirmed) && echo.Result == "allow") await Run(confirmed);
    break;
```